Verification of an Enterprise Frontier Safeguards (EFS) setup on Claude Platform starts with test requests when the platform holds the bucket. The platform attaches the customer's user profile ID to these requests and sends them through the workspace with EFS on. Because Anthropic attributes the test requests to the customer whose ID they carry, the platform fills them with harmless content.